**`content[:2000]` in the index summary**

`content[:2000]` is the Python slice that limits how much of each document Claude reads when building an index summary in the Claude Cookbook's Summary Indexed Documents example, a RAG method that ranks documents by their summaries. Only the start of the text enters the prompt for `claude-sonnet-5-5`, because the initial ranking does not require much information. The code comment describes the cap as 2000 words, though slicing a Python string this way keeps the first 2,000 characters.

```python
prompt = f"""
Summarize the following sublease agreement.
Sublease agreement text:
{content[:2000]}...
Summary:
"""
```

The prompt is shortened here to show the slice.